**`leave_cause` in `meeting_assistant_updated`**

`leave_cause` is an optional field of the `meeting_assistant_updated` activity in the Claude API's compliance feed (`GET /v1/compliance/activities`). It says why the Claude Meetings assistant left a meeting and is set only when `action` is `ended`. The values are `asked_to_leave`, `meeting_ended`, `meeting_idle`, `notice_not_posted`, `participants_not_verified`, `removed_by_host`, `service_ended`, `stop_requested` and `unspecified`.

```json
{
  "type": "meeting_assistant_updated",
  "action": "ended",
  "leave_cause": "meeting_ended"
}
```